**Do Fable and Mythos models stream, or just Opus and Sonnet?**

*We're evaluating several newer Claude families and our harness sends `"stream": true` on every Messages API request.*

Fable and Mythos models stream as well. Among the 5-series Claude models, Messages API streaming supports these IDs:

- Fable: `claude-fable-5-2`, `claude-fable-5-1`, `claude-fable-5`
- Mythos: `claude-mythos-5-2`, `claude-mythos-5-1`, `claude-mythos-5`
- Opus: `claude-opus-5-6`, `claude-opus-5-5`, `claude-opus-5`
- Sonnet: `claude-sonnet-5-6`, `claude-sonnet-5-5`, `claude-sonnet-5`
- Haiku: `claude-haiku-5-5`

The `claude-mythos-preview` model is supported too. Your harness can keep `"stream": true` for each of these models and receive the response incrementally. Streaming itself is a stable feature rather than a beta.